Students on a debate-practice site complain that their opponent bot paraphrases the argument they made a moment ago. The site's Python backend runs the standard on-demand compaction loop on the Claude API: it submits the entire history for summarizing, then swaps all of it for the returned message.

Switching to keep-tail compaction (beta header `compact-2026-09-04`, available on `claude-opus-5-6`) preserves the latest rounds verbatim and alters two steps:

- **What is compacted:** only the older messages are sent, rather than the whole history.
- **What replaces the history:** the returned message followed by the kept turns, rather than the returned message alone.

```python
if summary.stop_reason == "compaction":
    history = [{"role": "assistant", "content": summary.content}, *recent]
```

In this code `summary` is the compaction response and `recent` is the kept tail. The `stop_reason` check, the rules for continuing from the summary and every request after the swap remain as they were.